**The Ocean Depths Theme in Anthropic's theme-factory Skill**

Anthropic's GitHub repository anthropics/skills holds skills for Claude. Its README defines skills as folders of instructions, scripts and resources that Claude loads dynamically to improve performance on specialized tasks. One of those folders is the theme-factory skill, and among its theme files is `skills/theme-factory/themes/ocean-depths.md`, which defines a theme called Ocean Depths.

The file opens with a single sentence of description: "A professional and calming maritime theme that evokes the serenity of deep ocean waters." That sentence gives the theme a tone, professional and calming, and a subject, the deep sea.

Four named colors make up the palette, each written as a hexadecimal color code. They are Deep Navy at `#1a2332`, Teal at `#2d8b8b`, Seafoam at `#a8dadc` and Cream at `#f1faee`, listed in that order.

Typography is settled in two lines of the file:

```markdown
- **Headers**: DejaVu Sans Bold
- **Body Text**: DejaVu Sans
```

Both entries name DejaVu Sans, so Ocean Depths separates headings from running text by weight. A title is set in DejaVu Sans Bold, and the paragraph below it is set in DejaVu Sans.

The whole definition is short. It consists of the description, the four-color palette, the two fonts and a closing list of recommended uses.